**One tool, two calls, two different verdicts**

Two calls to `write` in a Claude Managed Agents session do not have to be treated alike. One might go straight through while the next is held for approval or refused, because the server judges each call separately, using that call's input and the session content gathered so far. No call gets more than one result: it runs, is denied or pauses. The permission policy that produces this behavior is `auto`.